**Claude for Work: customer access to User data**

Claude for Work, which covers the Team and Enterprise plans, allows the customer organization to access and export data submitted by its Users. Conversation history is one example of such data. This follows from the customer's role as "Controller" of User-submitted data under Anthropic's Commercial Terms of Service; Anthropic acts as the "Processor," handling the data on the customer's behalf.